A nonprofit's volunteer coordinator can't tell where a fault lies. His instructions for Claude load, then the step that pulls projects from the team workspace fails. Either he wrote something wrong or the link to the workspace is broken.

Anthropic's "The Complete Guide to Building Skills for Claude" recommends testing the MCP independently. MCP is the connection through which a skill calls a service's tools, as with the Notion MCP. The test is to ask Claude to call the MCP directly, without the skill, using a request like this one:

```
Use [Service] MCP to fetch my projects
```

The coordinator fills in his service's name and sends the request. The guide's rule for reading the result is that if this direct call fails, the issue is the MCP and not the skill. In that case he stops editing SKILL.md and turns to the connection status and authentication.